**Questions and answers: which Claude Agent SDK for Python release added it?**

*Can MCP servers be attached or detached at runtime?*
Yes. Runtime MCP server management came in 0.1.46 through `add_mcp_server()`, `remove_mcp_server()` and the typed `McpServerStatus`.

*When did past sessions become readable from Python?*
Also in 0.1.46, with the top-level `list_sessions()` and `get_session_messages()`. Labelling came next: 0.1.49 brought `tag_session()`, which applied Unicode sanitization, and `rename_session()`. Metadata lookup through `get_session_info()` was a 0.1.50 addition, as were the `tag` and `created_at` fields of `SDKSessionInfo`.

*Is there a typed message for rate limits?*
`RateLimitEvent` was added in 0.1.49. In that release `AssistantMessage` also started preserving per-turn `usage`.

*Did `maxTurns` and `mcpServers` reach `AgentDefinition` together?*
No, the fields arrived in two batches. Version 0.1.49 supplied `mcpServers`, `skills` and `memory`, while `maxTurns`, `disallowedTools` and `initialPrompt` waited until 0.1.51.

*How does an individual tool parameter get a description in JSON Schema?*
Through `typing.Annotated`. Both `create_sdk_mcp_server` and the `@tool` decorator gained support for it in 0.1.52.

*Which version first listed `"auto"` as a permission mode?*
Version 0.1.57 extended the `PermissionMode` type with `"auto"`, which brought the Python SDK to parity with the TypeScript SDK and with CLI v2.1.90+.

*What single version covers everything above?*
Version 0.1.57 is the latest release named in these answers.